**Q: Our marketplace check came back with a `plugin_warnings` section. How is it laid out, and how do I know whether to act on one?**

In a plugin marketplace validation report from the Claude Plugins API (Claude Enterprise organizations only), `plugin_warnings` has one entry for every plugin that has warnings. An entry gives the plugin's `name` and a `warnings` array:

```json
{
  "name": "name",
  "warnings": [
    {
      "error_code": "marketplace_sync_zipball_symlink_dangling",
      "message": "message"
    }
  ]
}
```

`error_code` is a stable identifier for the kind of warning, and further codes may be added. `message`, a placeholder above, describes the issue, such as what would be left out and why, and tells you what to do, if anything.